**Zoom REST v2 as current, GraphQL v3 as beta**

Version 2 of the Zoom REST API, marked current, and version 3 of Zoom GraphQL, marked beta, are the two interfaces on which the Zoom plugin's REST reference skill is based. The versions show in the paths: the GraphQL endpoint is `/v3/graphql`, not under `/v2/`. Both status labels are those given by the skill itself, `build-zoom-rest-api-app`, which is part of the partner-built Zoom plugin for Claude in anthropics/knowledge-work-plugins.